`customer-inquiry-intake`, a skill in the Claude for Manufacturing plugin, returns a provisional bid/no-bid recommendation on a customer's RFQ (request for quotation) and re-scores it when the customer answers open questions. If an answer flips the recommendation, the skill instructs Claude to say plainly that it changed and why. The skill gives its reason in one sentence: "A recommendation that silently reverses between two readings is worse than either version of it."